**Briefing: Anthropic's May 22, 2025 agent capabilities release**

**What was announced.** On May 22, 2025, Anthropic announced four new capabilities on the Anthropic API, aimed at developers who want to build more powerful AI agents. They were the code execution tool, the MCP connector, the Files API, and the ability to cache prompts for up to one hour. MCP stands for Model Context Protocol. All four capabilities were made available in public beta.

**What Anthropic said they enable.** According to the company, these features, together with Claude Opus 4 and Sonnet 4, let developers build agents that do four things without custom infrastructure:

- They execute code for advanced data analysis.
- They connect to external systems through MCP servers.
- They store and access files across sessions.
- They maintain context for up to 60 minutes.

**How they fit the existing API.** The four additions joined features that the Anthropic API already offered, such as web search and citations. Anthropic presented the old and new features together as a toolkit for building AI agents.

**The illustration Anthropic offered.** To show the capabilities in combination, the announcement described a project management agent. Such an agent could use the MCP connector with Asana to reference tasks and assign work, and it could upload relevant reports through the Files API. The code execution tool would let it analyze progress and risks, while extended prompt caching would keep costs down as the agent maintained full context. The agent was an illustrative example of how the four pieces combine.